**Claude Code complains that a custom `/steward` isn't loading. Our repository has `.claude/skills/steward/SKILL.md`, so I assume that's the culprit. Should I delete or rename it?**

Leave that file as it is. PR Steward reads `.claude/skills/steward/SKILL.md` as instructions, and so does the watch, which is the ongoing work that Claude does on a pull request after you run the built-in `/ship` or `/steward` command. The file isn't what triggers messages about a custom command not loading, such as a line that starts `to use your /steward`. When a message concerns a custom `/steward`, look for a different skill or command named `steward`. That is the one to rename, or to keep by turning off the built-in commands, followed by a restart of Claude Code.